**Q: We run on Claude Platform on AWS. Do I list user profiles with the same bearer-token curl command as on api.anthropic.com?**

No, both the host and the authentication differ. On Claude Platform on AWS, the beta List User Profiles endpoint is reached at a regional `aws-external-anthropic` host, and curl signs the request with your AWS credentials through `--aws-sigv4`:

```bash
curl https://aws-external-anthropic.$AWS_REGION.api.aws/v1/user_profiles \
    -H 'anthropic-version: 2026-10-21' \
    --aws-sigv4 "aws:amz:$AWS_REGION:aws-external-anthropic" \
    --user "$AWS_ACCESS_KEY_ID:$AWS_SECRET_ACCESS_KEY" \
    -H "x-amz-security-token: $AWS_SESSION_TOKEN" \
    -H "anthropic-workspace-id: $ANTHROPIC_AWS_WORKSPACE_ID"
```

`AWS_REGION` appears in both the URL and the signing string. The access key pair goes in `--user`, the session token in `x-amz-security-token`, and the workspace ID in `anthropic-workspace-id`.